# Code Review: A Timestamp at the Top of a Cached System Prompt

A pull request adds Claude API prompt caching to a service that sends one large system prompt with every request. The `system` field it produces looks like this, with the time filled in freshly on each call:

```json
"system": [
  {"type": "text", "text": "Current time: <timestamp>. <large shared prompt>", "cache_control": {"type": "ephemeral"}}
]
```

**Reviewer's comments**

The marker is in the right place. For a large system prompt shared across many requests, the `cache_control` breakpoint belongs on the last system text block. The problem is the text in front of it. Prompt caching is a prefix match, so a change anywhere in the prefix discards the cache for whatever follows. This timestamp opens the system prompt and differs on each call, which makes the shared prompt behind it uncacheable regardless of markers.

Adding breakpoints further down would not repair it. When the ordering is wrong, no number of `cache_control` markers helps, and when it is right, most caching comes for free. Stable text must be physically ahead of volatile text in the rendered prompt.

**Requested change**

Keep the system block free of per-request values:

```json
"system": [
  {"type": "text", "text": "<large shared prompt>", "cache_control": {"type": "ephemeral"}}
]
```

Drop the timestamp if the prompt does not need it. If it is needed, move it to the very end of the prompt. Apply the same treatment to any UUID or random ID that the service interpolates per request, since each of those changes the prefix just as the timestamp does.